Turning detailed designs and multi-layered tasks into code on the first try is an ability that Figma's Chief Design Officer, Loredana Crisan, ascribed to one model used in Figma Make. She also credited it with "an impressive creative range" in producing complex, interactive apps and prototypes there. The model in her assessment, which Anthropic's Figma case study quotes, was Claude Opus 4.6.